A video-streaming company deploys its catalog agents' server to a Kubernetes cluster. An engineer has the private key file that will sign tokens naming each agent, and she considered baking it into a custom container image to get it onto the server.

Self-hosted Claude Managed Agents takes the agent identity signing key on Kubernetes through a secret and a chart value. First she creates the secret in the `cma-server` namespace from the key file:

```bash
kubectl -n cma-server create secret generic cma-agent-identity --from-file=agent-identity/signing-key.pem
```

Next she opens the server chart's values file and sets `server.agentIdentity.secretName` to `cma-agent-identity`, the name used in the command. These two steps give the server the key. The `agent_identity` section of the settings file is a separate step, and there `key_file` is `/run/cma-server/agent-identity/signing-key.pem`.